**Q: Security reviewer here. Where do I get the SOC 2 report and pen test results for Claude for Government?**

Request access through the Anthropic Trust Center at trust.anthropic.com. That is the channel for assurance materials on Claude for Government, including the SOC 2 Type 2 report and the penetration testing summary. Ask for the security architecture overview as well if your review goes deep on the Claude Desktop sandbox, the local virtual machine where Chat and Cowork run code and shell commands. The overview is the document that lays out the detailed threat model and the isolation design.